Zero tokens read from cache and 151,629 tokens written to it: that was the usage of the standard request in the Claude Cookbook's demo of May 15, 2025 (model constant `claude-sonnet-5-5`), where nothing had been warmed. After a one-token warm-up, the numbers swapped to 151,629 read and 0 created, which confirmed the hit. To check speculative prompt caching on the Claude API the same way, monitor `cache_read_input_tokens`, with `cache_creation_input_tokens` beside it, in the response's `usage`. In Python, inside an open `client.messages.stream(...)` block named `stream`:

```python
response = await stream.get_final_message()
print(f"Cache read input tokens: {getattr(response.usage, 'cache_read_input_tokens', '---')}")
print(f"Cache creation input tokens: {getattr(response.usage, 'cache_creation_input_tokens', '---')}")
```